# Troubleshooting: a Message Batch delete request does not succeed

This entry covers the Delete a Message Batch endpoint of the Claude API's Message Batches API, as defined in the beta API reference.

## The batch is still in progress

A running batch cannot be removed, because Message Batches become deletable only when their processing is finished. To get rid of an in-progress batch, cancel it before you send the `DELETE` request.

## The response has HTTP status 400

Open the response body and read `error.details.error_code`. This endpoint defines two codes of its own, and they share status 400:

- `claude_code_key_creator_not_member`
- `organization_on_hold`

The status number cannot tell you which of the two you received, so the code in the body is the value to log. These are not the only possible failures, since any method can also return the general HTTP errors.

## The request on Google Cloud (Anthropic managed) was copied from another platform

Compare your command with the working form for a finished batch:

```bash
curl https://claude.googleapis.com/v1/projects/$ANTHROPIC_GOOGLE_CLOUD_PROJECT/locations/global/workspaces/$ANTHROPIC_GOOGLE_CLOUD_WORKSPACE_ID/invoke/v1/messages/batches/$MESSAGE_BATCH_ID \
    -X DELETE \
    -H 'anthropic-version: 2026-10-21' \
    -H "Authorization: Bearer $(gcloud auth application-default print-access-token)"
```

Check these points in order:

1. The host is `claude.googleapis.com`.
2. The variables `ANTHROPIC_GOOGLE_CLOUD_PROJECT` and `ANTHROPIC_GOOGLE_CLOUD_WORKSPACE_ID` are set, because both become part of the URL.
3. The segment `locations/global` follows the project, and `invoke` comes just before `/v1/messages/batches/`.
4. The bearer token is the output of `gcloud auth application-default print-access-token`.